**Someone told me to always make Claude reason step by step because it's free quality. True?**

It isn't free. Chain of thought (CoT) prompting makes the output longer, and that increased output length may impact latency. The test for using it is whether the task requires in-depth thinking that a human would need to work through. If it does, CoT is worth considering; weigh the benefit against the possibility of slower responses.

These two considerations come from the evaluation answers in the Claude Cookbook guide "Retrieval augmented generation" (July 2, 2024), whose recorded run used Claude 3 Haiku for generation and Claude 3.5 Sonnet as judge.